Session counts add up across every project named in one request when the Claude Compliance API lists cloud-run (remote) sessions by project. Two projects with 3,000 sessions each exceed the ceiling of 5,000, so `GET /v1/compliance/apps/sessions/remote` returns a 400 `invalid_request_error`:

```text
The projects in project_ids[] have too many sessions to list by project. Send fewer projects, or list without project_ids[]: each session names its project in claude_project_id.
```

If only one project was named, the second sentence starts with `List without project_ids[]`. Listing that way and matching on `claude_project_id` works, though some sessions are missing from the unfiltered list.